Marcus manages software for a game studio that limits which outside hosts its Cowork sessions can contact. While pointing Cowork's usage events at the studio's log server, he assumes he must also add that server to the list of permitted sites, and he opens **Organization settings > Capabilities** to do it.

That step is unnecessary. For Cowork monitoring, which exports events to an OpenTelemetry collector on Team and Enterprise plans, the collector doesn't need an entry in the **Additional allowed domains** field. If sessions run in the Cowork VM and the organization restricts network egress, Cowork adds the collector's hostname to the session's allowlist itself. Marcus enters the URL in the **OTLP endpoint** field in **Organization settings > Data and privacy** and saves. He still makes sure the collector is reachable from users' devices, since by default events travel over each device's network connection.